An external auditor of pit safety is about to be added as a Slack guest to a mining company's channel, and the site manager asks the developer what governs Claude once an outsider is present.

The answer is `guest_policy` in the Claude Tag API, which is in beta and available only to Claude Enterprise organizations. It holds a guest policy object that controls what Claude does while a Slack guest is in the channel. An organization owner finds it in claude.ai under **How should Claude work in channels with guests**.

The nearest level that sets it supplies the value: the channel, then the workspace, then the organization's Slack defaults. If none of them sets it, this applies:

```json
{"type": "restrict"}
```

The developer checks those levels in that order to tell the manager which policy is in force.